# The life of one progress reminder in a Claude Fable 5.2 conversation

On the Claude API, Claude Fable 5.2 sometimes runs many tool calls while writing little for the user. The harness, meaning the code that sends requests and executes tools, can prompt an update on platforms that support mid-conversation system messages. One reminder passes through four stages.

**Setup.** The harness sets `thinking.display` to `"summarized"` or to `"updates"` (beta, header `thinking-display-updates-2026-08-18`). The default, `"omitted"`, leaves every `thinking` block without text, so a count taken there cannot tell a step that carried an update from one that carried none.

**Counting.** After each tool-calling step, the harness looks for a `text` block or a `thinking` block containing text. A step with neither gave the user nothing to read and extends the consecutive count.

**Insertion.** Once several such steps have passed in a row, the harness appends a turn-scoped system message after the newest tool results. It carries `clear_at: "next_user_message"`, a beta option that needs the header `mid-conversation-system-clear-at-2026-08-21`. Its text reads:

```text
The user hasn't heard from you in a while: say in a few words what you're doing, then continue.
```

**Retention.** Every later request still includes the reminder in `messages`, word for word. Deleting or rephrasing it counts as editing an earlier turn, and the thinking blocks that come after it become invalid.

In Anthropic's multi-turn coding tests, this reminder cut the longest silent stretch of Claude Fable 5.2 roughly in half, and neither tokens nor time went up noticeably. The system prompt text that requests an opening line, brief updates and a closing recap had a visible price in the coding tests: about 20 percent more output tokens per task.